# Code review: moving a legacy service from 0.5.4 to 0.5.7 of the Anthropic TypeScript SDK

**Pull request summary:** raise anthropic-sdk-typescript, Anthropic's TypeScript client for the Claude API, from 0.5.4 (released 2023-07-11) to 0.5.7 (released 2023-07-19).

**Comment 1, on the lockfile.** The diff shows that the SDK no longer depends on `qs`. That is expected: 0.5.7 removed `qs` as an unneeded dependency. Please search our own files for imports of `qs`. If we use it directly and only received it through the SDK, we should declare it ourselves.

**Comment 2, on the description.** The text says that we are upgrading "to get custom `fetch`". We already have it. Support for passing the client a custom `fetch` function shipped in 0.5.4, the version we are leaving, so please drop that reason.

**Comment 3, on the model parameter.** A change that does belong in the description is the typing of the model param, the request parameter that names the model. Version 0.5.7 added a flexible enum to it, an enum being a type that lists named values. Run the type checker over every call that sets a model and confirm that it passes.

**Comment 4, on the model name.** The author asked why our old sample script names claude-2. It was copied from the SDK's API examples, which were changed to reference claude-2 in 0.5.4 on 2023-07-11. That explains where the name came from, and it reflects the examples of July 2023. Which model the service calls is a separate decision from this upgrade.

**Verdict:** approve once the description is corrected and the `qs` search is done.